**Q: New admin here. How do I check whether we're on the old seat-based Claude Enterprise plan?**

Open Organization settings > Members, at claude.ai/admin-settings/members, and look at the seat labels. Seats named "Standard" and "Premium" mean that your organization is on an older seat-based Claude Enterprise plan, the kind with per-seat usage limits, and not on the current usage-based billing model. Read the names carefully, because the same page can also show seats called "Chat" and "Chat + Claude Code". Those belong to a different legacy setup, a usage-based Enterprise plan with two seat types. If you do see Standard and Premium, note that this billing model can't carry on past your next contract renewal.